**Q: We're Microsoft 365 Copilot customers. I heard we can use Claude models inside some Office apps. Is that accurate?**

It is. According to Anthropic, Microsoft 365 Copilot customers can also work with Claude AI models directly within Excel and PowerPoint. Those are the two apps Anthropic names for Copilot customers. Anthropic mentions this option in addition to its own add-ins, Claude for Microsoft 365, which cover Excel, PowerPoint, Word and Outlook. Organizations access those four add-ins with a Claude account or by routing traffic through an existing LLM gateway to Claude models on Amazon Bedrock, Google Cloud's Vertex AI or Microsoft Foundry.